Creating a new skill, improving one that already exists and measuring skill performance are all covered by a single plugin in Anthropic's GitHub repository anthropics/claude-plugins-official. That repository is the home of Anthropic's own plugins and of the `claude-plugins-official` marketplace for Claude Code. The plugin that handles these three kinds of skill work is named skill-creator, and its folder is `plugins/skill-creator`.